**Who decides where the memory tool's files live, and does it keep my customers' memories separate out of the box?**

You decide, and separation is your job. The Claude API memory tool, which lets Claude keep files that persist between sessions, is a client-side tool: you control storage through your own implementation, and your tool handlers carry out the file operations that Claude requests.

The reference implementations have no built-in access control, so nothing in them keeps one customer's notes away from another customer's conversation. For a multi-user system, add two things to your tool handlers: a separate memory directory for each user, and authentication. Whatever storage you choose, never let API keys, passwords, tokens or other secrets go into memory files.